A restriction is a kind of Claude for Government Config setting that acts as a limit. Each level below the tenant can tighten what the levels above it set but cannot loosen it. The tightest of the values takes effect, with one exception: values set below a lock, which stops lower levels from changing a setting, don't apply. With a tenant session idle timeout of 30 minutes, for example, an organization can set 15, while a value of 60 has no effect.